A freight broker's agent enters shipments in a desktop tool using Claude's computer use tool, on a model with preserved thinking. The developer removes old screenshots and asked the API to discard the reasoning this invalidates, but his request sets `thinking.type` to `"between_tools"`.

That combination doesn't work. The automatic option is `thinking.block_binding.prefix_mismatch_behavior` set to `"drop_block"`, sent with the `thinking-binding-controls-2026-08-01` beta header and a `thinking.type` of `"adaptive"`. It has no support for a `thinking.type` of `"between_tools"` or `"disabled"`.

If he keeps either of those types, on a model that accepts it, his application has to clean the history itself. It finds the earliest screenshot that was pruned, then removes every `thinking` block and every `redacted_thinking` block after that point. Leaving the invalid blocks in a request can produce a 400 error.